`platform = "aws"` and `platform = "google_cloud"` make the Anthropic Terraform provider manage resources on Claude Platform on AWS or on Claude Models on Google Cloud (Anthropic managed). In both modes the provider uses your cloud credentials and needs `workspace_id`, the `wrkspc_...` ID of a workspace that already exists. The `aws` mode also requires `aws_region` and `aws_account_id`. The `google_cloud` mode requires `google_cloud_project` and accepts an optional `google_cloud_location`, whose default is `global`.

```terraform
provider "anthropic" {
  platform       = "aws"
  aws_region     = "us-east-1"
  aws_account_id = "123456789012"
  workspace_id   = "wrkspc_01..."
}
```